Rahul, a startup's technical founder, is choosing tools for a new coaching app. He likes Expo and plans to use the newest React Native release he can, but the app must also hold Zoom sessions, and he wants to check compatibility first.

The `zoom-meeting-sdk-react-native` skill, in the partner-built Zoom plugin in Anthropic's repository anthropics/knowledge-work-plugins, reports two limits for the Zoom Meeting SDK for React Native: "Current docs note React Native support up to `0.75.4`; Expo is not supported."

That statement reflects the docs that were current when the skill was written. On its terms, Rahul would build without Expo and pick React Native `0.75.4` at most when using `@zoom/meetingsdk-react-native`. The skill also includes `troubleshooting/version-drift.md`, a list of official sources in `references/official-sources.md`, and platform requirements in `examples/setup-guide.md`.